`claude_code.session.count` is an OpenTelemetry metric that Claude Code emits when a session starts, so finding it in your backend confirms that a metrics-exporting setup works. `claude_code.user_prompt` serves the same purpose for a setup that exports only logs. It is an event rather than a metric, and you check for it after submitting a prompt.